"Unrelated use of the same name" is the category for search matches that an `anthropic` Python SDK 0.x to 1.x upgrade leaves exactly as they are. The searches match on text, so they also catch code with no connection to the SDK. Typical members of the category are `httpx` calls made to other services, `urllib.parse`, a pydantic `.parse_obj` call, and a `temperature` variable that describes something like a thermostat. None of these needs an edit.